The tools team at a video game studio uses Claude Models on Google Cloud (Anthropic managed) for internal build scripts. An admin has been told to sign off on the safeguards program's terms but can't find where the button lives.

For Enterprise Frontier Safeguards (EFS), which is in beta, acceptance starts in the Claude Console. Open the Programs page at `https://platform.claude.com/settings/programs`, find the **Enterprise Frontier Safeguards** card, and click **Accept terms**. Some admins won't see that button. In that case, click **Open Verification Portal** on the same page, then click **Accept terms** inside the portal.

The Verification Portal can ask you to confirm the program requirements before you accept. Open the Claude Console from the Google Cloud console first, because Console links open in whichever Anthropic organization your browser is signed in to.